A replacement Enterprise Admin API key, created in claude.ai for a Claude Enterprise organization, asks for care at two moments. When you select scopes, include every one your program needs, since a scope can't be added to the key later. When the secret appears, copy it into your secrets manager. It starts with `sk-ant-api01-`, and the full value is shown only once.